# Developer Questions About Agent Skills on the Claude API

**What are Agent Skills?**
They are folders of instructions, scripts, and resources that Claude can load when needed. Anthropic often refers to them simply as Skills.

**How do they reach Claude on the Claude Developer Platform?**
Developers add them to Messages API requests.

**Is there a prerequisite?**
Yes. Skills require the Code Execution Tool beta, which supplies the secure environment they need to run.

**Do I have to write a skill before using the feature?**
No. With Anthropic-created skills, Claude can read and generate four kinds of files: Excel spreadsheets with formulas, PowerPoint presentations, Word documents, and fillable PDFs. Developers with other use cases can create custom Skills to extend Claude's capabilities.

**How are versions of custom skills handled?**
There are two routes. The `/v1/skills` endpoint provides programmatic control over custom skill versioning and management. The Claude Console allows developers to create, view, and upgrade skill versions.

**What did Anthropic say it was planning when it introduced Skills?**
It said it was working toward simplified workflows for creating skills and toward enterprise-wide deployment capabilities, so that organizations could more easily distribute skills across their teams.

**What changed on December 18, 2025?**
In an update with that date, Anthropic announced organization-wide management for skills and a directory featuring skills built by partners. The same update said Agent Skills had been published as an open standard for cross-platform portability.